**Decision guide: choosing a skill in Bluesky Posts Skills**

Automations.app's Bluesky Posts Skills plugin for Claude offers separate skills for separate writing tasks. The situations below point to four of them.

**Drafting or reporting is about to start, and the account details need to be fixed first.** Choose `bluesky-account-identity-brief`. Its job is to pin five things in advance: the correct Bluesky handle, DID, account identity, audience and brand voice.

**An organic post has media that needs describing.** Choose `bluesky-accessible-media`. It writes alt text and media descriptions that people can read, and it supplies visual-copy QA, meaning a quality check. Its stated scope is organic Bluesky posts.

**Approved assets already exist and need to be arranged into an editorial plan.** Choose `bluesky-content-repurpose-calendar`. Working from those existing approved assets, it plans a balanced editorial calendar for Bluesky. It is the wrong tool for anyone who wants posts queued or sent, because it does no scheduling and no publishing.

**A content idea needs to be tested.** Choose `bluesky-editorial-experiment`. It designs a small Bluesky content experiment that humans review, and the design includes a defensible comparison, decision rules and integrity checks.

In short, the identity brief comes ahead of writing or reporting, the media skill serves a post's visuals, the calendar skill reuses approved material, and the experiment skill structures a comparison.